Picture a Claude app that produces an SVG during an eval case. A runner could save the file, screenshot it as well, and leave the markup fenced in the reply, but the claude-api skill's build-eval workflow wants a single copy recorded and rendered by the viewer. The screenshot is skipped and the fenced block is not relied on. Whenever a turn already carries attachments, the full viewer (`build-report.mjs`) suppresses that turn's inline-render toggle. The one place for the output is `Turn.attachments`, the attachment list on the trace turn.